A line such as "You have used 82% of your monthly budget." can appear across the top of the Claude Desktop window as a warning that an LLM gateway's spend limit is near. The administrator writes the one-line text and sets it in the `banner` configuration key. Showing each person their own figure relies on serving configuration per user, and a bootstrap server is one way to do that.